Claude Mythos 5 runs with adaptive thinking always on. In adaptive thinking the model itself decides how much to think, and the effort parameter steers that decision. On the Claude API the default value of effort for Claude Mythos 5 is `high`, so that level applies unless a request sets a different one. Use of the model requires verification through an Anthropic program.